**`session.status_idle` and stop reasons under a budget**

`session.status_idle` is the event that ends a streaming loop over a Claude Managed Agents session, and `ev.stop_reason.type` on it gives the reason. When the session has a budget (a spend cap), two stop reasons end the turn: `end_turn` means the agent finished, and `budget_reached` means the cap fired first. In Python, for an existing `session`:

```python
BETAS = ["managed-agents-2026-04-01"]
stop_reason = None
with client.beta.sessions.events.stream(session.id, betas=BETAS) as stream:
    for ev in stream:
        if ev.type == "session.status_idle":
            stop_reason = ev.stop_reason.type
            break
```